**Q: I'm new to this. When integrating Claude with another system, should that system notify my app, or should my app keep checking for new work?**

Those are the push-based and pull-based approaches, and the evaluation set of the Claude Cookbook guide on retrieval augmented generation (July 2, 2024) contrasts them.

A push-based approach uses webhooks, meaning the other system calls an endpoint that you expose. It is the more scalable option, but it has security implications because that endpoint is public.

A pull-based approach, in which your app does the checking, is easier to implement. Its drawback is inefficiency, since it makes unnecessary calls.

Push wins on scalability and pull wins on ease of implementation, so the choice depends on which matters more for your integration.